A backend developer's internal dashboard lists skill changes in his company's Claude organization. A teammate deleted a skill this morning, yet the dashboard shows nothing. His query to the Compliance API activity feed, `GET /v1/compliance/activities`, filters only on `claude_skill_*` types.

A likely cause is that the skill works as a plugin. For such a skill, the feed records a plugin activity in place of the skill activity:

| Skill activity | Recorded instead |
|---|---|
| `claude_skill_created` | `claude_plugin_created` |
| `claude_skill_deleted` | `claude_plugin_deleted` |
| `claude_skill_enabled` | `claude_plugin_enabled` |
| `claude_skill_disabled` | `claude_plugin_disabled` |
| `claude_skill_security_scan_completed` | `claude_plugin_security_scan_completed` |

Replacement breaks the naming pattern: `claude_skill_replaced` corresponds to `claude_plugin_version_created`. To catch deletions of both kinds, he requests both types:

```
GET /v1/compliance/activities?activity_types[]=claude_skill_deleted&activity_types[]=claude_plugin_deleted
```